Questions that open with "Tell me about a time..." are behavioral, and those that open with "How would you handle..." are situational. Each competency for a role receives 2-3 of the first kind, 1-2 of the second kind and follow-up probes. That mix defines the question bank of interview-prep, a skill in the human-resources plugin of anthropics/knowledge-work-plugins.